**My Agent SDK app lost an MCP server with a timeout that blames sleep or a clock change. I can't use the interactive `/mcp` menu from code. What do I call?**

The Agent SDK has a reconnect method in each language:

- **TypeScript:** `reconnectMcpServer()`
- **Python:** `ClaudeSDKClient.reconnect_mcp_server()`

Use it after the message `MCP server "<name>" connection timed out. Your computer went to sleep or its clock changed while connecting.` Claude Code produces that text when a connection attempt timed out and the system clock jumped forward during it. Make sure the machine stays awake until the new attempt finishes. If the server then connects, nothing else needs repair.